**Self-hosted sandbox for Managed Agents: just start the worker and forget it?**

It takes ongoing operation. The worker is the program that executes the agent's tool calls on your machines, and with a self-hosted sandbox in Claude Managed Agents (beta) you are responsible for its hosts, their hardening, their network limits, and the environment key that it authenticates with. You also manage the sandbox lifecycle and the mounting of files and GitHub repositories, which Anthropic handles in a cloud environment. Network reach follows your own network policy instead of rules set on the environment. On Claude Platform on AWS and Claude Models on Google Cloud (Anthropic managed), the worker uses the platform's credentials in place of an environment key.